`unauthorized_client` covers three situations in signing in with Claude, a Beta Service. On a code exchange, it can mean that **Offline access** was turned off after the person approved a request with `offline_access`: turn the setting back on and send the code again before it expires, since the refusal doesn't spend it. On a code exchange with any other cause, contact your Anthropic account team. From the revocation endpoint, it means that a public client (one with no client assertion) sent `connection_id` or `user_profile_id`, and the fix is to send `token`.